`calculation-assumptions.md` is a reference file of the tax-season-organizer skill in Anthropic's Small Business plugin, kept in the GitHub repository anthropics/knowledge-work-plugins at `small-business/skills/tax-season-organizer/reference/calculation-assumptions.md`. It documents the math and the assumptions behind quarterly estimated tax calculations. The file instructs Claude to always surface those assumptions in its output, so that the business owner's accountant can adjust them.